`display: "summarized"` changes what a Claude Haiku 5.5 response shows of the model's thinking. Without it, the thinking text is omitted, since omission is the default for this model. With it, the response includes thinking summaries. The default applies even though adaptive thinking is on by default for Claude Haiku 5.5, so thinking can be active while none of its text is visible.